**Getting live repository state into a Claude Code skill**

A skill sometimes needs facts that change from run to run, such as which branch is checked out or what the working tree looks like. In a Claude Code skill, writing an exclamation mark and then a shell command in backticks supplies that data ahead of the skill's run. This line provides the branch:

```yaml
- Branch: !`git branch --show-current`
```

And this one provides the short status:

```yaml
- Status: !`git status --short`
```

The claude-code-setup plugin's skills reference in anthropics/claude-plugins-official calls the technique dynamic context injection.